**Footer mode arrows in Claude Code**

The mode arrows in the Claude Code footer got new characters in version 2.1.359 (January 5, 2027). On Windows and Linux, ⏵⏵ was replaced by ►►. The release note named only those two platforms, and it advised that any tool reading the screen should accept both forms of the arrows rather than matching just one.